`sendFile` is the file-sharing method of the Zoom Video SDK for Web, and it belongs to the chat client returned by `client.getChatClient()`. Its second argument is the receiver's ID. Passing `0` there delivers the file to everyone, while passing a `userId` delivers it to that one person, as the Zoom plugin's reference in anthropics/knowledge-work-plugins shows.

```javascript
const chatClient = client.getChatClient();

// Send file to everyone (receiverId = 0)
await chatClient.sendFile(file, 0);

// Send file to specific user
await chatClient.sendFile(file, userId);
```